A property manager named Tobias gives Claude context from Drive and Slack without trouble, but the maintenance-request tool he depends on has no connector for Claude. His workaround is to retype the open requests into a note every morning and paste the note into the conversation.

The tool runs in a browser, so Claude in Chrome covers the gap. Claude in Chrome serves as the bridge to tools that lack a connector: if something lives in a browser, Claude can both read its pages and act on them. Tobias signs in to the maintenance tool in Chrome, because Claude can't log in on his behalf, and then asks Claude to read the open requests directly from the page. If he also wants something done in the tool, Claude can act there too, and by default it asks him before any sensitive action.